**Nothing to resume from after the error**

A nonprofit's annual-report writer lets the Claude SDK continue long drafts on its own. One afternoon the call throws an error after several continuations, and the developer digs through the error for something that would let the draft pick up from the last good point.

With automatic resuming for Resumable Messages (beta, header `resumption-2026-10-08`), that search finds nothing. If one of the resuming requests fails, the call returns that request's error and no resumption token. The turn has to be started again.

The error handler should keep the original request at hand and resend it as a fresh turn. This outcome differs from a turn that reaches the developer's limit or gets no token: there the SDK returns the turn as it is, with any incomplete block in `incomplete_content`.